Hardcoding a single group identifier in a shared config file is a mistake when one pipeline provisions workspaces across two Claude organizations. A rate limit group's ID is not the same from one organization to the next, so the pipeline needs a lookup per organization before it sets any workspace limits. The value to fetch is the Rate Limits API's `rate_limit_id`, found under that name in workspace list entries and as `id` in organization rate limit entries. Both lists require Admin API credentials.